**Timing of `user.custom_tool_result`**

`user.custom_tool_result` returns a custom tool's output to a Claude Managed Agents (beta) session, and for an allowed call it can be sent as soon as the `agent.custom_tool_use` event arrives. There is no need to wait for `session.status_idle`. In a session without async tools, that idle event is still emitted for the call with a `requires_action` stop reason, and your client can ignore it. A second result for the same call is accepted by the server but has no effect.